**Do we need two versions of our plugin, one for Cowork and one for engineers in the terminal?**

*Our sales folks work in claude.ai and Cowork, and our developers live in Claude Code. I'd hate to maintain the same thing twice.*

One plugin is enough. A Claude Team or Enterprise organization can roll out a single plugin that reaches members in claude.ai and Cowork as well as developers in the Claude Code command line. The controls are in two places: plugin availability in **Organization settings** decides what members can use in claude.ai and Cowork, and Claude Code managed settings hold plugin policy for the command line. Planning the rollout means deciding between those two or using them together.